**My understanding is that with the Zoom Meeting SDK on macOS I initialize, pick join or start, and auth completes somewhere after that. Correct?**

No, auth comes earlier than that. In the lifecycle that the Zoom plugin (part of Anthropic's knowledge-work-plugins repository) lays out in its macOS Lifecycle Workflow reference, SDK auth callback success is step 2. It follows app startup and SDK initialization, which is step 1, and it precedes join/start flow selection, which is step 3. So the callback reports success first, and the choice between joining a meeting and starting one comes after it.

Meeting controller registration and in-meeting feature activation come later still, as step 4, once the join or start flow has been selected. The order for the first four steps is therefore initialize, authenticate, select join or start, then register controllers and activate features.